**Why a route's HTTP method doesn't reveal its permission**

Permission names in Claude Models on Google Cloud (Anthropic managed) have the short form `resource.verb`. It is tempting to read the verb off the request, so that every `DELETE` means `.delete` and every collection means `.list`. Four groups of routes show where that guess fails.

The first is memory deletion. `DELETE /v1/memory_stores/{memory_store_id}/memories/{memory_id}` removes a single memory and requires `memoryStores.update`. The same permission governs updating the store, creating and changing memories, and redacting a memory version. `memoryStores.delete` is reserved for removing the entire store.

Deployment runs are the second. `GET /v1/deployment_runs` returns a collection, yet it requires `deployments.get`, as do `GET /v1/deployment_runs/{deployment_run_id}` and `GET /v1/deployments/{deployment_id}`. The reach of `deployments.list` ends at `GET /v1/deployments`.

In the third group, actions have their own verbs instead of sharing `deployments.update`:

```
POST /v1/deployments/{deployment_id}/run       deployments.run
POST /v1/deployments/{deployment_id}/pause     deployments.pause
POST /v1/deployments/{deployment_id}/unpause   deployments.unpause
```

The Safety Cases API supplies the fourth, and it goes the opposite way. The action route `POST /v1/compliance/review/cases/{id}/respond` has no `respond` permission and is authorized by `complianceReviewCases.update`. The word "update" understates the effect, since responding to a Safety Case closes it.

Among the predefined Google Cloud IAM roles, `roles/claude.viewer` covers only the deployment run reads in this list. The memory deletion and the three deployment actions need `roles/claude.user` or `roles/claude.admin`, and the `respond` call needs `roles/claude.admin`.